**Cache-stability tests in commerce-agents**

Anthropic's commerce-agents repository tests prompt cache stability in three files:

- `tests/test_role_registries.py` builds each role's prompt and tools twice and compares bytes, checks the cache marks, and checks that non-prompt settings change nothing.
- `commerce-common/tests/test_prompt_assembly.py` covers the block builders, the context clock, the rolling marker and the cases where that marker is skipped.
- `tests/test_turn_loop.py` pins both loops to the same blocks, marker and clean history.

The commerce-prompt-caching skill says a deployment's own tests carry the same three checks.